**Rolling out the authorization server route for an MCP tunnel**

The authorization server route, which carries Claude's OAuth calls through an MCP tunnel in Claude Enterprise, is added on each cluster or host that runs the tunnel stack. The steps are to add the route, let the proxy connect to the authorization server, check the proxy's server certificate, and apply the change to the running tunnel stack. With Argo CD, turn off automated sync for these steps.